To keep editing a Claude-built presentation in Google's slide editor, you need a copy of it in your Google Drive. Claude Slides can create that editable copy for anyone who has connected Google Drive to Claude. The steps run in this order: Share, then Export, then the Send to list, where the destination to select is Google Slides.